**Where Zoom Team Chat API paths come from and what URL they sit under**

Paths such as `/chat/channels` in the Zoom Team Chat API sit under the base URL `https://api.zoom.us/v2`. Their canonical description is the OpenAPI JSON at https://developers.zoom.us/api-hub/team-chat/methods/endpoints.json. Both addresses are given by an endpoint inventory whose methods and paths were generated from the official Zoom API Hub `paths` object. That inventory is `references/team-chat.md`, the Team Chat reference in the rest-api skill of the partner-built Zoom plugin for Claude in anthropics/knowledge-work-plugins.